**Q: Full list of model IDs that work with workload authorization grants, please. Is Haiku on it?**

Two Haiku models are on it. Workload authorization grants, the beta feature (available by request) through which agents in Claude Managed Agents obtain MCP server access tokens under their own identity, support these 20 models on the Claude API:

- **Haiku:** `claude-haiku-5-5`, `claude-haiku-4-5-20251001`
- **Sonnet:** `claude-sonnet-5-6`, `claude-sonnet-5-5`, `claude-sonnet-5`, `claude-sonnet-4-6`
- **Opus:** `claude-opus-5-6`, `claude-opus-5-5`, `claude-opus-5`, `claude-opus-4-8`, `claude-opus-4-7`, `claude-opus-4-6`, `claude-opus-4-5-20251101`
- **Fable:** `claude-fable-5-2`, `claude-fable-5-1`, `claude-fable-5`
- **Mythos:** `claude-mythos-5-2`, `claude-mythos-5-1`, `claude-mythos-5`, `claude-mythos-preview`